A procurement manager opens a new dashboard and sees one designer capped at $50,000 a day and another marked as unlimited. Both readings are mistakes in how the dashboard handles List Effective Spend Limits (`GET /v1/organizations/spend_limits/effective`), the beta Claude API endpoint for Claude Enterprise organizations, which Claude Console organizations cannot use. A row's `amount` is the effective limit, written as a non-negative integer decimal string in the minor unit of `currency`. For USD that unit is cents, so `"50000"` is $500. A `null` `amount` says only that no limit applies for that row's `period`. Periods resolve independently, so a member with a `null` daily row may still be capped weekly or monthly. The dashboard should check all of a member's rows before showing "unlimited".